**Q: So for standalone mic chunks to Zoom Scribe, I should restart the recorder each time rather than use one timeslice session?**

Yes. The Scribe troubleshooting guide in the Zoom plugin from anthropics/knowledge-work-plugins advises against relying on one long `MediaRecorder.start(timeslice)` session for standalone chunk uploads. Its preferred fix is to rotate the recorder per chunk.

The cycle has five steps. Start the recorder, record one chunk window, stop the recorder, upload that blob, and then start a new recorder for the next chunk. This addresses the failure where later timeslice blobs from a single session are partial WebM/Opus clusters without fresh container headers, so chunk 2 onward transcribes as empty or much weaker text.